A hydrologist has finished a flood model and wants to give field staff a small interactive web page for it on Domino. He is starting from an empty folder and would like the project to suit Domino's proxy from the outset.

The Domino Data Lab plugin for Claude includes a command for starting such a project:

```
/domino-app-init
```

It initializes a new Domino-ready web application with one of four options: Vite+React, Streamlit, Dash, or Flask. It also configures proxy-compatible settings and `app.sh`, so the settings he was concerned about are part of the initial setup. He adds the plugin from claude.com/marketplace/plugins/dominodatalab with "Add to Claude", decides which of the four frameworks suits his page, and runs the command.